Daniel's team at a media company reaches Claude through AWS. He holds an AWS access key, secret key and session token, and he wants to fetch the output of a bulk tagging job. The snippet he found online uses an Anthropic API key as a bearer token, which is not what he has.

On Claude Platform on AWS, the Retrieve Message Batch results request goes to a regional `aws-external-anthropic` host and is signed with AWS SigV4 through curl's `--aws-sigv4` and `--user` options. The session token goes in `x-amz-security-token`, and the workspace ID goes in the `anthropic-workspace-id` header:

```bash
curl https://aws-external-anthropic.$AWS_REGION.api.aws/v1/messages/batches/$MESSAGE_BATCH_ID/results \
    -H 'anthropic-version: 2026-10-21' \
    --aws-sigv4 "aws:amz:$AWS_REGION:aws-external-anthropic" \
    --user "$AWS_ACCESS_KEY_ID:$AWS_SECRET_ACCESS_KEY" \
    -H "x-amz-security-token: $AWS_SESSION_TOKEN" \
    -H "anthropic-workspace-id: $ANTHROPIC_AWS_WORKSPACE_ID"
```

The Message Batch results stream back as a `.jsonl` file, one line per request.